# Inline or External? Choosing Where a Claude Code Plugin's Hooks and MCP Servers Go

In a Claude Code plugin's manifest, `.claude-plugin/plugin.json`, the `hooks` and `mcpServers` fields each take one of two forms: a string path to a JSON file, or an inline configuration object. The manifest reference in Anthropic's plugin-dev plugin gives guidance on which to choose.

**For hooks** (default `"./hooks/hooks.json"`):

- A simple plugin can use inline configuration, under 50 lines.
- A complex plugin should use an external JSON file, for example `"hooks": "./config/hooks.json"`.
- Multiple hook sets belong in separate files for different contexts.

The inline form nests an event name, a matcher and a list of hook actions:

```json
{
  "hooks": {
    "PreToolUse": [
      {
        "matcher": "Write",
        "hooks": [
          {
            "type": "command",
            "command": "bash ${CLAUDE_PLUGIN_ROOT}/scripts/validate.sh",
            "timeout": 30
          }
        ]
      }
    ]
  }
}
```

**For MCP servers** (default `./.mcp.json`):

- A simple plugin can define a single inline server, under 20 lines.
- A complex plugin should use an external `.mcp.json` file.
- Multiple servers always go in an external file.

An inline server is keyed by its name and carries `command`, `args` and `env` entries:

```json
{
  "mcpServers": {
    "github": {
      "command": "node",
      "args": ["${CLAUDE_PLUGIN_ROOT}/servers/github-mcp.js"],
      "env": {
        "GITHUB_TOKEN": "${GITHUB_TOKEN}"
      }
    }
  }
}
```

The two size thresholds differ, 50 lines for hooks and 20 for a server. Both inline examples refer to the plugin's own files through `${CLAUDE_PLUGIN_ROOT}`, which the plugin-structure skill uses for portable path references.